**Why examples in a Claude prompt are powerful**

Examples are especially powerful in a prompt for Claude because they show rather than tell. With a sample input and its ideal output, you demonstrate the desired result directly and do not have to describe exactly what you want in words. The demonstration makes prompts much more reliable. It also helps Claude understand subtle requirements that might be hard to express in instructions alone.